The probe, found at `shared/latency-optimization/latency_probe.py` in the claude-api skill, is a script that times one request shape without running the application. It sits alongside `/claude-api latency-optimize`, the workflow for cutting time per completed task on the Claude API. That workflow's rules still apply to any timing: nothing billed runs without the user's yes, and when no eval is available, timings are labeled "quality not checked".